**Q: To halt a busy Claude Managed Agents session, we loop over all its thread IDs and send `user.interrupt` to each one. Most of those seem to do nothing. Why?**

Most of those IDs probably belong to a dynamic workflow run, and an interrupt that names one of a run's threads stops nothing. A thread is one agent's context-isolated event stream within the session.

In Managed Agents (beta), `user.interrupt` stops the agent's turn in two cases: when it has no `session_thread_id`, and when `session_thread_id` names the primary thread. One interrupt of either form is enough for that, so the loop over run threads can go.

Even the effective interrupt ends no run. The runs might pause or keep running afterward. To end them, send a `user.message` asking the agent to stop its runs.